**Q: My meeting tool takes a guest list and sometimes a repeat rule like "weekly, four times". Can a Claude tool describe that, or is it limited to simple top-level values?**

A Claude API tool's `input_schema`, the JSON Schema for its arguments, can hold arrays, nested objects and optional fields. Anthropic's example tool `create_calendar_event` models your case:

```python
"input_schema": {
    "type": "object",
    "properties": {
        "title": {"type": "string"},
        "start": {"type": "string", "format": "date-time"},
        "end": {"type": "string", "format": "date-time"},
        "attendees": {
            "type": "array",
            "items": {"type": "string", "format": "email"},
        },
        "recurrence": {
            "type": "object",
            "properties": {
                "frequency": {"enum": ["daily", "weekly", "monthly"]},
                "count": {"type": "integer", "minimum": 1},
            },
        },
    },
    "required": ["title", "start", "end"],
}
```

Only `title`, `start` and `end` are required, so `attendees` and `recurrence` are optional. Your "weekly, four times" rule fits as `frequency` `weekly` with `count` 4.